To keep balances out of sight while using Claude's Personal Finance beta in a web browser or on desktop, a user opens Personal Finance, goes to the 3 dots menu, and selects "Turn on privacy mode." That command activates privacy mode, the Personal Finance feature announced in the Claude changelog on December 18, 2026, which hides balances though chats stay unhidden.